**The `desktop:` overlay in the Claude apps gateway**

The `desktop:` overlay is the part of the gateway's configuration that takes Desktop settings. Claude Code 2.1.232 (August 13, 2026) widened it to accept every released Desktop setting, where before it took 11 hand-listed keys. Its contents are validated at boot against Desktop's own schema, and any unknown or invalid key makes boot fail.